**Finding the worktree path from a Claude Code hook**

A hook that must know which git worktree Claude has entered should take the path from the JSON input Claude Code passes to it. The field is `cwd`: it holds the worktree root, then changes whenever Claude runs `cd`. Locating the hook's own script works differently. A command like the one below continues to execute the copy in the session's starting directory, because entering a worktree leaves `${CLAUDE_PROJECT_DIR}` unchanged.

```bash
${CLAUDE_PROJECT_DIR}/.claude/hooks/check-style.sh
```